**We want users to choose a color with a picker and set a value on a slider. Can we bend AskUserQuestion to do that?**

A custom tool is the better fit. `AskUserQuestion` in the Claude Agent SDK offers up to 4 options per question with short string labels. For sliders, color pickers or multi-field forms, define a custom tool whose input schema matches what your UI collects.

If you started from Anthropic's AskUserQuestion HTML previews demo, the server-to-browser pattern carries over unchanged. The server waits on a promise, the browser gathers the user's input, and the browser's reply resolves that promise so the run can continue.